An agricultural supplier's ordering tools use a Claude Enterprise MCP tunnel that has reached the limit of two certificate authorities (CAs). The engineer has listed the fingerprints that installs use and wants to free a slot.

Once no replacement is under way and the required tool call tests pass, an Owner compares that list with the unrevoked CAs under **Certificates**. A CA missing from the list gets revoked. When every CA is listed, nothing is revoked.

To make room in that second case, remove a cluster or host whose CA no other install shares. If none qualifies, or the tunnel has just one install, contact the Anthropic account team. For a research preview tunnel, release 3.0.0 or later is required.